# Worked example: recovering a tool-using turn after its resumption token expires

An agent on claude-opus-5-6 uses Resumable Messages, the Claude Platform beta enabled by `resumption-2026-10-08`. A resumption token lets a resuming request continue an unfinished turn. The agent's latest resuming request returns a 400 with the code `resumption_token_unusable`.

**Finding the cause.** This code has three possible causes: expiry, a request outside the token's scope, or a token that the API can't use. A scope mistake would be fixed by resending from inside the scope. Here the token expired, so the agent continues without a token.

**Considering a retry.** The agent could resend an earlier resuming request with that request's token and blocks, then discard the later responses. Server tools might run a second time. The option lasts only until the earlier token expires, and in this example it has expired too.

**Preparing a new `user` message.** The agent chooses to ask Claude to continue and checks the turn's blocks first.

| Block | State | Action |
| --- | --- | --- |
| `server_tool_use` | has a result | keep |
| `tool_use` | not skipped | keep, and add a `tool_result` |
| `mcp_tool_use` | no result, not skipped | remove |
| `connector_text` | no tool call or `fallback` block after it | remove |

The `tool_result` goes at the start of the new `user` message. A skipped `tool_use` call would need no result, and the removal rule spares skipped `server_tool_use` and `mcp_tool_use` blocks.

**Variation.** Had the turn ended in a refusal, the agent would leave the `tool_use` call unexecuted and send an error result for it.